Two engineers at a freight company disagree about their customs-classification agent on the Claude API. One wants the tariff guide fetched on demand through a lookup tool. The other points out that nearly every shipment requires checking it.

How often the guide is consulted settles the question. If most calls use the reference material anyway, keeping it in the system prompt with prompt caching is cheaper. Prompt caching reuses tokens on later requests instead of reprocessing them, and in the Python SDK a breakpoint after the stable text looks like this, with `GUIDE` holding the tariff text:

```python
system=[{"type": "text", "text": GUIDE, "cache_control": {"type": "ephemeral"}}]
```

A retrieval tool costs a tool turn whenever the material is needed, so it wins only when the reference context is large and rarely hit. For this customs agent, the cached system prompt is the better fit.